Type-only changes form the first listed exception to SemVer (Semantic Versioning) in the Anthropic Python SDK. The term covers changes that affect static types and leave runtime behavior unbroken. Such a change can be backward-incompatible and still be released in a minor version of the `anthropic` package. The condition is strict: to qualify under this exception, the change must touch static types alone.